**Deleting a Claude file with a Foundry resource name and key**

A Foundry resource name, a Foundry API key and a file ID are the inputs for this deletion request. The resource name becomes the first part of the host, before `.services.ai.azure.com`. The key goes in an `api-key` header, where the direct Claude API example uses `Authorization: Bearer`. The segment `/anthropic` comes before the usual files path.

```bash
curl https://$ANTHROPIC_FOUNDRY_RESOURCE.services.ai.azure.com/anthropic/v1/files/$FILE_ID -X DELETE -H 'anthropic-version: 2026-10-21' -H "api-key: $ANTHROPIC_FOUNDRY_API_KEY"
```

The result is the Microsoft Foundry version of the Claude API's Delete File call.